**Where 1456x819 and 924x1307 come from**

These two sizes are what the Claude API produces from a 1920x1080 screenshot and a 1075x1520 scan. They cost 1560 and 1551 visual tokens, each just under a ceiling of 1568 per image. That ceiling explains why the screenshot does not stop at 1568x882, and why the scan shrinks at all when neither side reaches the 1568 px edge limit. Both results belong to the standard image tier, used by every Claude model except Claude 4.7 and later.